On Monday morning a nonprofit's communications officer cannot find the project holding her gala invitation designs. She asks the workspace administrator whether someone deleted it or whether she merely lost access.

The administrator can look in the Compliance API activity feed. Deleting a Claude Design project produces a `design_project_deleted` activity (object `DesignProjectDeleted`), which identifies the project with `design_project_id`, a value such as "design_proj_01HX...". The record also carries an `actor` and an optional `created_at`.

```http
GET /v1/compliance/activities?activity_types[]=design_project_deleted
```

He matches the missing project's ID against the `design_project_id` values returned, paging until `has_more` is `false`. A match confirms the deletion. Loss of access is a different event: a revoked membership appears as `design_project_member_removed`.